**Q: Allow rule `mcp__reports__v2` does nothing in Claude Code. The MCP server is named `reports__v2`. Why?**

The double underscore inside the server's name causes this. Claude Code reads `mcp__reports__v2` as a rule for a server named `reports`, and it reads the shorter `mcp__reports` the same way. As allow rules, neither one matches the tools of `reports__v2`.

For any MCP server whose name contains `__` or ends in `_`, write the wildcard form, `mcp__<server>__*`, with the whole name:

```json
{
  "permissions": {
    "allow": ["mcp__reports__v2__*"]
  }
}
```

Deny and ask rules behave differently: in those roles, both `mcp__reports__v2` and `mcp__reports` do also cover every tool of the `reports__v2` server.